Adoption of Claude Enterprise can be distributed across many groups or clustered in a single one. If one group shows little activity, two questions come first: does that group have access to Claude, and has it received proper enablement so that members are aware of it? The analytics signal that reveals this spread is active members, by group, which counts as a breadth signal because it concerns how many members use Claude.